A hotel's front-desk chatbot, built on the Claude API by a developer named Tomás, gets an ordinary question from a jet-lagged guest: "What time is it?" Tomás has been pasting the time into his prompt by hand during testing, and the value is stale minutes later.

Tool functions address this problem. They are Python functions that Claude can call when it needs additional data, and they exist to give Claude access to real-time information or the ability to perform actions. If Tomás provides a date/time tool, then when the guest asks "What time is it?", Claude would call that tool to get the current time. The same approach covers actions as well as lookups, such as a function that sets a reminder.